**Is there any way to stop a Managed Agents session from running up a huge bill?**

Yes. Claude Managed Agents (beta, header `managed-agents-2026-04-01`) offers a session budget, an optional hard ceiling on what one session may spend. While the session works, the platform keeps pricing everything it consumes at public list rates. That running total is called the session's list cost. Once the list cost reaches the budget, the platform stops issuing new model requests for the session.

If your sessions are launched by a deployment, you don't need a different mechanism. Deployments take the same budget and apply it to each session they start.